# Two kinds of evidence: authentication and path in a Claude Enterprise MCP tunnel

An MCP tunnel stack that is being routed through a network's HTTP forward proxy raises two separate questions. Did Anthropic accept the tunnel client? And did the client reach Anthropic through the forward proxy?

The tunnel client's log answers the first. A `relay authenticated` line means that Anthropic accepted the connect token. On Docker Compose, an operator filters the log from the deployment directory:

```bash
docker compose logs tunnel-client | grep -E "relay authenticated|at capacity"
```

The install passes if the `relay authenticated` lines carry the operator's route names and `at capacity` never shows up. A Helm install must meet those same two log conditions plus a third: every gateway pod reports `2/2` under `READY`.

None of this answers the second question. A tunnel client that lacks the forward proxy's address connects straight to Anthropic and still passes these checks. The path is shown by the client's `doctor` command, which passes when each of the two `relay.anthropic.com` hostnames has a `path` line naming the forward proxy and an `auth` line beginning with `OK`. The `path` lines begin with `SKIP`, because the `auth` check tests the connection.

The difference matters on a running Helm stack whose forward proxy was added under `networkPolicy.egress.mcpServers`. Its egress policy needs a follow-up change, which takes away the pods' direct route to Anthropic. A clean log does not permit that change. It may be made only once `doctor` shows the forward proxy in use on each pod.